**An auction catalog with three odd symptoms**

An auction house's Java service drafts lot descriptions with an agent that looks up past sale prices. It ran Claude Sonnet 5.5 with thinking off, and it now runs Claude Sonnet 5.6 with adaptive thinking. The API reports no errors, yet some descriptions are missing, others are cut short, and the "what the agent is doing" ticker shows nothing.

Three changes in Claude Sonnet 5.6 responses match these symptoms:

- A response can start with `thinking` blocks, so code that takes the first block as the description can miss the text.
- Thinking counts toward `max_tokens`, written `maxTokens` in Java and PHP and `MaxTokens` in C# and Go, so a limit sized for the description alone may be tight.
- The model's progress updates between tool calls come back empty by default.

The service's response-reading code needs updating for all three.